`ClaudeAgentOptions` is the options type of the Claude Agent SDK for Python. It took that name in version 0.1.0, replacing `ClaudeCodeOptions` so that the type matched the SDK's new branding. The rename was a breaking change, and developers had to update all imports and type references. From 0.1.0 on, code imports and builds the options like this:

```python
from claude_agent_sdk import query, ClaudeAgentOptions
options = ClaudeAgentOptions(...)
```